**Q: I learn much better by watching something happen than by reading about it. Does Claude Code have any kind of built-in tutorial?**

It does. Run the `/powerup` command in the Claude Code terminal:

```text
/powerup
```

You get interactive lessons with animated demos. For anything you're still wondering about afterward, you can put the question to Claude directly, since it can answer questions about its own features and limitations. Try something like "what skills are available?" or "how do I use MCP with Claude Code?"